`added_as_context: true` marks a withheld `text` block in a remote session transcript from the Claude Compliance API. Remote sessions are Cowork sessions that run in Anthropic-managed cloud environments, and their transcripts come from this endpoint:

```
GET /v1/compliance/apps/sessions/remote/{claude_remote_session_id}/messages
```

Claude's apps add some notes for the assistant to a user's message without showing them to the user. Some of these notes are withheld, and the `text` block for such a note is returned empty with the flag set. Other added text is returned in full.